**Q: Multi-document agents cookbook, LlamaIndex + Claude. Do I look up `agents["Houston"]` myself to ask about Houston?**

No. In the Claude Cookbook "Multi-document agents" notebook (Python, published March 2, 2024), you send every question to the top-level query engine, which sits above the per-city `ReActAgent` objects and selects one for you. A single call covers the whole system, and the final answer text is in `response.response`:

```python
query_engine = vector_index.as_query_engine(similarity_top_k=1, verbose=True)

response = query_engine.query("Who and when was Houston founded?")
print(response.response)
```

Here `vector_index` is the top-level `VectorStoreIndex` built from one `IndexNode` per city agent. The notebook sets Claude Opus 5.5 (`claude-opus-5-5`) as the LLM and uses the same `query_engine.query()` call for its Toronto, Houston, Boston and Chicago questions.